`add`, `list` and `delete` under `client.beta.sessions.resources` manage what is attached to a Claude Managed Agents session (beta), and their Ruby signatures differ. For `add` and `list`, the positional argument is the session ID. For `delete`, it is the resource ID, a value like `"sesrsc_01ABC..."`, while the session ID moves to the `session_id:` keyword. The file's own ID is not what `delete` expects.

```ruby
resource = client.beta.sessions.resources.add(session.id, type: "file", file_id: file.id)
client.beta.sessions.resources.list(session.id)
client.beta.sessions.resources.delete(resource.id, session_id: session.id)
```